No API key has to be entered in Claude to give an AI agent a phone line through this marketplace connector. Instead, the user authorizes access with OAuth, signing in with an existing account, a step the listing says is done in seconds. Free sign-up for that account is at agentphone.ai, and the connector it unlocks is AgentPhone.